Script output is what the agent reads in a Claude Managed Agents session with async tools (beta, select models). A script is short code that the agent writes to call its tools. When a tool finishes, the result is delivered to whichever script made that call, and the agent then reads the output that the script gives. Neither the script nor its output appears in any session event.